A game studio writes dialogue for side characters in nightly bulk runs through Claude, driven by a Ruby task. The developer wants to try a capability still in beta on these runs and cannot tell where to switch it on.

For beta features with Message Batches, which bundle many Claude API requests into one job, the Ruby SDK uses a separate namespace: `client.beta.messages.batches` in place of `client.messages.batches`. The `betas:` argument goes beside `requests:`, at the top level of the call:

```ruby
batch = client.beta.messages.batches.create(
  betas: betas, # the beta features to enable
  requests: [{
    custom_id: "request-1",
    params: {
      model: :"claude-opus-5-6",
      max_tokens: 16000,
      messages: [{ role: "user", content: "Write a greeting for a blacksmith" }]
    }
  }]
)
```

Here `betas` is the studio's own variable. Each request keeps its `custom_id` label and its `params` hash of message parameters.